**How to switch a PgBouncer that you run yourself to session mode (self-hosted Claude Managed Agents on Docker Compose)**

Use these steps before upgrading to 0.20.0 if your servers reach the database through the PgBouncer pooler in transaction mode and you want to keep the pooler. The alternative is to connect the servers directly to the database.

1. **Pick a quiet time.** Requests can fail during the switch.
2. **Raise the connection limits.** Allow 29 connections per server in the database and in any pool. The figure for Kubernetes is 58.
3. **Set the mode.** In `pgbouncer.ini`, set `pool_mode` to `session`. Change any override for your database or user as well.
4. **Reconnect.** Stop PgBouncer with its `SHUTDOWN` command and start it again.
5. **Verify.** Once any restart has finished, start a session.

**If you reload PgBouncer instead of restarting it**

When the mode changes without a PgBouncer restart, some API requests fail and sessions can stop answering for several minutes unless the servers restart. The same holds when a provider manages PgBouncer. Right after the change, run this in the running stack's directory:

```bash
docker compose restart cma-server
```

On 0.15.0 or earlier, the service has its earlier name:

```bash
docker compose restart cma-onprem
```

**Names to remember for a rollback**

Rollback commands use the names of the release that you return to. The Compose service is `cma-onprem` on 0.15.0 or earlier. On 0.14.0 or earlier, the admin command is also different: type `cma-onprem-admin` where later releases use `cma-server-admin`.